**Skipping the start of a fetched page (Python Agent SDK)**

When the opening portion of a web page should be passed over during a fetch, the Claude Agent SDK for Python lets the tool call state how many characters to skip. That count goes in the optional `offset` field of the `WebFetch` tool, which needs version 0.2.164 of the Python Agent SDK or a newer one. The address to retrieve goes in `url`, and the instruction to apply to the retrieved content goes in `prompt`. This input skips the first 5,000 characters:

```python
{
    "url": "https://example.com/guide",
    "prompt": "List the installation steps",
    "offset": 5000,
}
```